# How to bring an internal MCP server back into a session

Suppose an agent in self-hosted Claude Managed Agents uses an MCP server on your company network to look up inventory, and one day it has none of those tools. The session couldn't reach that MCP server and carried on without its tools. Work through the steps in order.

## 1. Repair the connection

Correct the connection or authentication failure first. Since the inventory server sits inside your network, confirm that your Managed Agents server is allowed to reach a private address.

## 2. Start another turn

Send the session a message. Your server retries most failed connections on each turn, so this can restore the tools without leaving the session.

## 3. Replace the session if needed

Some failures are never retried. If the tools remain absent, start a new session. When the failure was a `401` error, give the new session a vault that holds the MCP server's credential.

## 4. Plan for long runs once the tools return

An agent that calls only MCP tools gets no answers from a worker (the process that runs tools such as `bash`) or from a client. After 500 such tool-calling replies in a row on the primary thread, the turn ends with `tool_use_limit_reached_error`. You can't change that limit, but a `user.message` continues the session.

For a long inventory job, it is tempting to have the client send that message every time. Set a session budget before you do. An auto-continuing client with no budget lets the session spend an unlimited amount.